**Sorting contracts for assignment after an acquisition**

Handling contract assignment after closing starts with a contract list, which can come from a repository, a manual upload or the disclosure schedule. Every contract on it is classified by assignment mechanism as `auto-assign`, `consent-required`, `coc-provision` (a change-of-control provision) or `silent`. It is also placed in a tier: contracts that auto-assign go in `tier_4`, those with a change-of-control provision in `tier_3`, material ones needing consent in `tier_2`, and Required Consents in `tier_1`. The skill that uses this scheme is `integration-management`, part of the corporate-legal plugin in Anthropic's claude-for-legal repository.